Freelancers and small teams that want Claude to help with their bookkeeping can find an option in the Claude marketplace under the tagline "Financial OS for small businesses". That tagline belongs to SuperBooks, a bookkeeping product built for those two groups, and its listing sits at claude.com/marketplace/plugins/superbooks with an "Add to Claude" link.